A single example format in a prompt to Claude can set the structure for several items. Anthropic's market intelligence example supplies just one sample `<competitor>` block, written for a placeholder company called "Rival Inc", then asks for analyses of AcmeGiant and AcmeDataCo. The sample response shown with that prompt contains two `<competitor>` blocks, one per company, each with the same name, overview, SWOT and strategy elements as the template.